**Q: Some of our customers who don't qualify for ZDR already use the covered Claude models in our Microsoft Foundry subscription. Can we accept the terms now and sort out their traffic afterward?**

Move them first. On Microsoft Foundry, Amazon Bedrock, and Claude Models on Google Cloud (Google managed), zero data retention (ZDR) can apply to an entire subscription, account, or project. It can also switch on at any point after you accept the Platform Zero Data Retention terms.

Ineligible end customers already using the covered models there should have their traffic relocated before acceptance. If you've accepted already, relocate it right away.

One exception exists: when Anthropic has given you a later date for a particular model, you can move that model's traffic by that date instead.